**`computer_toolset_20260801` replaces `computer_20251124`**

`computer_toolset_20260801` is what a Claude Fable 5.2 request declares in `tools` for computer use. It takes over from `computer_20251124`, a tool type that Claude Fable 5 accepts with its beta header but that Claude Fable 5.2 rejects with a 400 error on every platform other than Amazon Bedrock. Swapping the declaration is half of the work; the agent loop also has to be updated for the toolset.